An IT security manager with a small team is curious whether big firms are already using AI to find weak spots in their systems before attackers do. KPMG offers one example. In an Anthropic interview dated November 23, 2026, Todd Lohr, KPMG US Vice Chair and Head of Client Technology & Innovation, said KPMG was using Claude Mythos to identify system vulnerabilities, and cyber AI more broadly to defend against them. Later in the interview he described looking at vulnerabilities across the enterprise with Claude Mythos and then using AI to quickly patch and secure against them. Lohr raised this while discussing how AI can be misused, and said it was an area where KPMG was investing heavily alongside partners like Anthropic.